**A timeout or API host setting that changes nothing**

You set a different API timeout or base URL, start a local session in Claude Desktop's Code tab, and see no difference. The explanation is that the desktop app assigns certain environment variables on its own, and `API_TIMEOUT_MS` and `ANTHROPIC_BASE_URL` are among them. Moving your value into a settings file such as `~/.claude/settings.json` won't help either, since Claude Code disregards settings-file values for these two variables while running a Desktop local session.